Grant `bedrock-mantle:CreateInference` to the AWS role of a self-hosted Claude Managed Agents server when its calls should use the Claude in Amazon Bedrock (`bedrock-mantle`) endpoint. That permission stands in for `bedrock:InvokeModel` and `bedrock:InvokeModelWithResponseStream`, the pair that the default `invoke_model` API uses. On that endpoint, model IDs get the prefix `anthropic.` by default, where `invoke_model` gives them `us.anthropic.` through `inference.model_id_prefix`. To select the endpoint on the `bedrock` provider, set `inference.api` (`CMA_INFERENCE__API`) to `messages`.